**Version and beta values for deleting a memory store**

Matching Anthropic's example requests for deleting a Claude API memory store means sending two header values: a version date and a beta name. The version date is `2026-10-21`, set in `anthropic-version`. The beta name is `agent-memory-2026-07-22`, set in `anthropic-beta`. Both go on the irreversible beta call `DELETE /v1/memory_stores/{memory_store_id}`, known as Delete a Memory Store.

```
anthropic-version: 2026-10-21
anthropic-beta: agent-memory-2026-07-22
```